**`structured_output` is missing run after run, the result says success each time, and my schema looks correct to me. How do I debug this?**

Suspect the schema anyway. In the Agent SDK, a result with `subtype: "success"` and no `structured_output` (`None` in Python, `undefined` in TypeScript) can come from a schema that nothing is able to satisfy. A simple case is a string whose `minLength` is larger than its `maxLength`.

Start by reading through the schema for constraints that contradict one another. When that turns up nothing, strip the schema down until outputs validate, then add your constraints back one at a time. It's also worth checking the result's `stop_reason` for `"refusal"`, since a declined request leaves the field empty too.